"But I only set it to the normal value," says a podcaster whose script for drafting show notes stopped working. The script sends a `temperature` of 1.0, and since switching to Claude API version `2026-10-21` it receives a 400 error.

The value makes no difference. In `2026-10-21`, a Messages or Message Batch request is rejected if it includes `temperature`, `top_p`, or `top_k` at all, default value or not. All three have to be deleted:

```bash
curl https://api.anthropic.com/v1/messages \
  -H "x-api-key: $ANTHROPIC_API_KEY" \
  -H "anthropic-version: 2026-10-21" \
  -H "content-type: application/json" \
  -d '{
    "model": "claude-opus-5-6",
    "max_tokens": 1024,
    "messages": [{"role": "user", "content": "Draft show notes for episode 12"}]
  }'
```

Moving the script to an Anthropic SDK or the `ant` CLI would not bring the options back, since their latest major versions no longer have the three parameters.